**We want Claude's bash tool to pipe and redirect output during builds. Is Anthropic's example Python validator too tight or too loose for that?**

Both. The example `validate_command` splits a command with `shlex.split` and rejects shell operators written as separate words:

```python
SHELL_OPERATORS = {"&&", "||", "|", ";", "&", ">", "<", ">>"}
```

That blocks spaced `&&` chaining, pipes and redirection, all of which Anthropic's other bash tool examples use, such as `cd /tmp && pwd` or `cat > fetch_joke.py`. At the same time, an operator attached to a word slips by: in `cat data.txt|grep x`, the text `data.txt|grep` remains one token.

Your application has to decide which commands and operators it permits. Treat the validator as a tripwire, and get real control by running the whole session in a container or virtual machine.